**Q: If Claude Duet reads my inbox and writes messages for me, what keeps private details from ending up with the wrong person?**

Anthropic released Claude Duet with two new protections aimed at this problem: a dedicated classifier and a safety system prompt. Together they check each message and guard against leaks of sensitive information. A classifier is an automated check that sorts content, and a system prompt is a set of standing instructions for the model. Anthropic's stated reason is that an agent that reads email and sends messages for a user, as the proactive agent app Claude Duet does, "is constantly deciding where information should go." Anthropic said it was continuing to develop and strengthen these protections.